The Infor connector in Anthropic's Claude for Manufacturing plugin lets teams look up records in Infor, such as the purchase orders and stock that buyers and planners check before they act. Making changes in Infor from Claude is done with a separate plugin, Infor's own. Anthropic's November 12, 2026 announcement said that Infor, which makes core software for manufacturers, was also releasing that plugin.